**`ListVODRegistration` and `VODTicketRegistration` (Zoom Events API)**

`ListVODRegistration` and `VODTicketRegistration` are the Zoom Events API operations on the registrations of a Video On-Demand (VOD) channel. `ListVODRegistration` is a GET request that lists them, and `VODTicketRegistration` is a POST request that makes a VOD channel registration. Each takes a hub ID and a channel ID. The Events reference in the partner-built Zoom plugin for Claude groups them under Video On-Demand Registrations.

```
GET  /zoom_events/hubs/{hubId}/vod_channels/{channelId}/registrations
POST /zoom_events/hubs/{hubId}/vod_channels/{channelId}/registrations
```